The privilege-log-review skill in Anthropic's claude-for-legal litigation-legal plugin tells Claude to analyze each attachment separately from its parent document. An attachment keeps its privilege designation unless it is confidently not privileged (❌), and it is flagged for the attorney when its privilege turns on a subjective call. The skill's own example is an email that might be privileged while its attached spreadsheet of sales numbers, being independently non-privileged, is not.